`anthropic_beta_tunnel_certificate`, a data source in the Anthropic Terraform provider, takes two required arguments, both of type String. `certificate_id` is the ID of the certificate and has the form `tcrt_...`. `tunnel_id` is the ID of the tunnel and has the form `tnl_...`. A minimal block sets both:

```hcl
data "anthropic_beta_tunnel_certificate" "example" {
  certificate_id = "tcrt_..."
  tunnel_id      = "tnl_..."
}
```